The person who looks after certificates at a logistics firm tests an internal HTTPS service that staff have Claude call with `curl`. The connection negotiates a cipher, but the output also includes a `sigalg` value beginning with `dsa`. The check, run with OpenSSL 3 or later, was:

```bash
openssl s_client -connect git.example.com:443 \
  -cipher ECDHE+AESGCM -groups P-256:P-384:P-521 \
  </dev/null 2>&1 | grep -E 'Cipher is|sigalg'
```

For the Claude Desktop change announced by "Claude may stop connecting to some older servers", a `sigalg` value that starts with `dsa` or `DSA` calls for a new certificate. He gets one from a certificate authority that signs with ECDSA or RSA, then runs the command again. This result takes priority over a cipher name. The steps apply to Claude for Government and Claude Desktop on third-party (3P), with a deadline of January 4, 2027.